**Receiving Claude's tool arguments while they are being generated**

Rather than waiting for a tool's complete JSON input to be buffered, you can have the Claude Messages API stream the parameters incrementally and infer their types as it goes. This is chosen per custom tool, by giving `eager_input_streaming` the value `true` in that tool's definition. To opt one tool out of streaming despite an active fine-grained-tool-streaming beta, use `false`:

```json
"eager_input_streaming": false
```

Leaving `eager_input_streaming` at its default of null means the beta headers decide what happens.